**Audio in a user message gets rejected, I know. Will an `audio` or `refusal` field on an assistant turn break my Claude request the same way?**

No, the assistant side is more lenient. For messages with the `assistant` role, Claude's OpenAI SDK compatibility layer ignores three things: the `audio` field, the `refusal` field, and any content part whose type is `refusal`. That differs from `input_audio` parts in `user` messages, which return a 400 error.

Ignored also means that the data has no influence on the conversation. If something stored in those fields should count as part of the history, move it into the assistant message's `content`, either as a string or as `text` parts. Both of those forms are fully supported.